A support engineer is wiring a ticketing system's MCP server into Claude Code. Each time he corrects a line in `.mcp.json`, he quits Claude Code and starts it again to test the change, and when the connection fails he has little to go on.

The Reconnect action in `/mcp` handles both problems. Claude Code 2.1.139 (May 11, 2026) changed Reconnect so that it picked up edits to `.mcp.json` without a restart. The same release made a failed reconnect show the HTTP status and the URL. His loop becomes shorter: save the edit to `.mcp.json`, run `/mcp`, and choose Reconnect. If the attempt fails, he reads the HTTP status and URL on screen and compares them with what he meant to configure.